**Controlling remote reach into linked computers**

*"People on our Team plan link their laptops through Claude Desktop. Can I stop phones and browsers from using those machines, or at least check new devices first?"*

Both controls exist in Organization settings > Capabilities, and both apply to the unified Claude experience.

Turn off **Computer access** to cut remote use: web, mobile, and scheduled tasks then can't use a user's linked computer.

For the device check, use **Require trusted devices**. It requires users to verify each new device before that device can connect remotely to Claude on their computer. Computer access remains something owners can limit after the separate chat and Cowork experience ends on February 1, 2027 for organizations without zero data retention.